**No reply from the token endpoint: send it again**

Your server posted a customer's authorization code to `auth.claude.com` and the connection dropped before any answer came. You can't tell whether the request landed. In Linked billing (Claude Platform OAuth, beta), the move is to repeat the exchange once with the identical code. Two outcomes are possible. If the original request was lost on the way and the code is under 5 minutes old, you get the normal response. If the original was processed, the one-time code is already spent, no state is altered, and the reply is `invalid_grant`.